A sound designer at a game studio owns a plugin that names and tags audio clips, and she keeps it in sync with a Git repository. After pushing a fix one afternoon, she notices that she is still on the earlier version and suspects that the sync has broken.

A Claude Platform change from January 7, 2027 offers another explanation. On that date, Git-synced updates to member-owned plugins became able to wait for their content scan. While an update waited, the member kept the version they already had. Her situation matches the conditions of that change: the plugin is owned by a member, and the update arrives through Git sync. Seeing the old version after a push is therefore consistent with an update that is waiting for its scan. The change said that such updates can wait, which does not mean that every update does.